Admins who wanted the Claude Science desktop app to stop looking for updates in the background had a config.toml key for it, with limits. Manual updates stayed available to members inside the app, so a Mac copy could still move from a browser tab to its own window after a member installed one. Macs already running Claude Science in its own window needed version 0.1.69 or later for the key to work. The setting was `auto_update = false`, placed under `[update]`. The desktop app has closed; Claude Science is now in Claude.